Customer support chat is really several different tasks wrapped in a single customer interaction, ranging from question answering to information retrieval to taking action on requests. Anthropic therefore advises splitting the ideal interaction into every task you want Claude to perform before you start building. The split ensures that each task can be prompted and evaluated, and it shows the range of interactions your test cases must account for. Some customers find an interaction flowchart of possible conversation inflection points helpful here.